# Questions from a fund's back office about Claude's financial services plugins

**Are these plugins only for bankers and analysts?**
No. Anthropic's open-source financial services plugins extend Claude across financial modeling, equity research, investment banking, private equity, and fund administration. Two of the add-on plugins address back-office work: fund administration and operations.

**Where do they come from?**
They are published in a public GitHub repository. You add it to Claude as a marketplace, and then add individual plugins from it, beginning with the financial analysis core plugin that the add-ons build on.

**What does the fund administration plugin do at period end?**
It can reconcile the general ledger and trace breaks. It prepares accruals and roll-forwards, writes variance commentary, and ties out NAV, the fund's net asset value.

**What does the operations plugin do?**
Its job is know-your-customer (KYC) paperwork. The plugin parses KYC documents and checks them against a rules grid.

**One of us works in Claude Code rather than Claude. Is that a problem?**
It is not, because the financial services plugins work in both Claude and Claude Code.

**Can we act on a NAV tie-out or variance commentary as soon as Claude produces it?**
Not before a review. Any AI-generated financial analysis, including output from these plugins, should always be checked by qualified professionals before it is used in decision-making.